The two maintainers of a public-transit trip planner keep an old laptop running in the office and log in to it remotely, purely so they can edit network restrictions if the Claude Console ever blocks them.

IP allowlisting (beta) has a built-in replacement, and Anthropic recommends it. Select **Allow admins to access this settings page from any IP address** in the Claude Console, or **Allow owners to access this settings page from any IP address** in claude.ai. An admin (an owner in claude.ai) on an unlisted network can then reach the allowlist settings, and nothing else, to fix the list.

The trade-off is that an attacker who compromises an admin's or owner's session could update the allowlist remotely. If the organization has set up the Compliance API, its Activity Feed records allowlist changes so they can be audited.